When a self-hosted GitHub Enterprise Server (GHES) hostname points to an internal or private network address, connecting that server to Claude Code's Code Review (the Team and Enterprise feature that comments on pull requests) fails during setup. The error shown in this situation reads "Public cannot be private". An administrator fixes it by changing DNS or network settings until the name resolves to a publicly routable IP address, and then running setup again.